**Self-test: predict which tools are on**

Each item concerns the `agent_toolset_20260401` entry, the built-in toolset of Claude Managed Agents (beta header `managed-agents-2026-04-01`). Read the JSON and answer before looking at the explanation.

```json
{
  "type": "agent_toolset_20260401",
  "default_config": { "enabled": true },
  "configs": [
    { "name": "web_fetch", "enabled": false },
    { "name": "web_search", "enabled": false }
  ]
}
```

**1. Can this agent use `bash`?**
Yes. `bash` belongs to the toolset, `default_config` sets `"enabled": true`, and nothing in `configs` names `bash` as an exception.

**2. What is the smallest change that removes `bash`?**
Add one object to `configs`: `{ "name": "bash", "enabled": false }`.

**3. How many fields does such an object need?**
Two. `name` identifies the tool, and `"enabled": false` turns it off.

**4. The key `enabled` occurs three times. Do all three mean the same thing?**
No. The occurrence in `default_config` is the toolset-wide default. The two occurrences in `configs` are per-tool settings, one for `web_fetch` and one for `web_search`.

**5. Must every tool that stays on be listed in `configs` with `"enabled": true`?**
No. Once the default is on, `configs` only has to carry the tools to be switched off, which is why this array has two items.

**6. Would a single item have disabled both web tools?**
No. An item names one tool, so `web_fetch` and `web_search` each get their own. They stay off unless the job as described needs the web.